Memory stores on Amazon Bedrock, the beta Claude Managed Agents feature for carrying text documents across sessions, are set up by following AWS's documentation. Requests to them use the `managed-agents-2026-04-01` beta header, and `agent-memory-2026-07-22` must not be sent. Access works differently from the other platforms too: no directory is mounted in the sandbox, and the agent gets at a store through memory tools that the service runs.